A medicinal chemist keeps switching programs: one to view a protein, another for compounds, another for the manuscript draft. He asks how much of this he could see in one place. Claude Science has built-in scientific renderers, viewers that display file types directly in the app.

They natively display five kinds of scientific object: protein structures, DNA sequences, multiple sequence alignments, genome tracks and small molecules. For him, that covers the target protein and the compounds.

Alongside these, Claude Science shows spreadsheets, interactive HTML, PDFs and notebooks. It also supports live LaTeX and Markdown for manuscript editing. His assay spreadsheet, the papers he reads as PDFs and his LaTeX draft can therefore be viewed in the same app as the structures.